No added tokens and no hidden characters: those are two properties of the mark found in text that supported Claude models generate. An engineer counting the tokens in a response has none to attribute to the mark, and one cleaning concealed characters out of text will find that the mark inserted none. The feature that behaves this way is Anthropic's text watermark.